**A host app can't set up AWS re-signing through parent settings**

An Agent SDK application, IDE extension, or other host that starts Claude Code can't use parent settings (the settings it supplies at launch) to get a pair of AWS credentials forwarded so that it can re-sign. Claude Code has an automatic pairing for `AWS_ACCESS_KEY_ID`, `AWS_SECRET_ACCESS_KEY`, and `AWS_SESSION_TOKEN`. When the host's pair names one of these conventional variables, an inert entry takes its place and that automatic pairing stays suppressed. This handling applies to `awsPairs` entries under `sandbox.credentials`.